A trainer who demonstrates spreadsheets in online workshops wants her archive tool to keep the slides and windows she presents, but it only saves her face. In the Zoom Windows Meeting SDK, screen share raw data is captured separately from camera video, so it needs a subscription with a different data type. The Zoom plugin's raw video capture guide uses `RAW_DATA_TYPE_SHARE` where camera capture uses `RAW_DATA_TYPE_VIDEO`:

```cpp
// Subscribe to share data instead of video
videoHelper->subscribe(userId, RAW_DATA_TYPE_SHARE);
```

No new callback has to be learned. The frames come through the same `IZoomSDKRendererDelegate::onRawDataFrameReceived()` method used for camera video, and with this subscription they hold the shared content instead of the camera picture. For the workshop archive, `userId` would be the trainer's ID.